The choice of model settles whether a CMEK organization on Claude Platform can mark a tool with `strict: true`. With a Claude Mythos or Claude Fable model it can't. With any other model it can, and what gets stored at rest is encrypted with the organization's key. CMEK means customer-managed encryption keys, and the tool setting is part of structured outputs, which follow this rule as a whole.